Version pinning of the Anthropic SDK keeps calls to Claude models numbered 4.6 or lower on Amazon Bedrock away from API version `2026-10-21`. The latest SDK defaults to that version, which those models don't support on Bedrock. An existing project stays on the SDK version it uses today, and a new install takes the last major version before `2026-10-21`. The pin belongs wherever the SDK is installed, so that a later install doesn't upgrade it. In Python, this command stays on that last major version:

```bash
pip install -U "anthropic[bedrock]<2"
```